Aiko has inherited a colleague's fork of the email agent demo from the anthropics/claude-agent-sdk-demos repository. She wants an inventory of what the running app has stored and which building blocks it knows about, without opening every folder.

Three listing endpoints in the demo's UI State and Components System give her that overview over HTTP:

```
GET /api/ui-states
GET /api/ui-state-templates
GET /api/component-templates
```

The first returns all UI states, meaning the persistent data that components display. The second lists UI state templates, the definitions that give a state its ID, name, description and initial value. The third lists component templates. None of the three takes a state ID in its path; when Aiko finds a state worth inspecting, `GET /api/ui-state/:stateId` fetches that one.